**Stopping the refusal middleware from adding betas**

An application in Java, Ruby, C#, TypeScript or Python can keep Claude's client-side refusal fallback middleware (beta) from adding any betas to its requests, at a cost: refusals will then carry no credit token. Go and PHP applications have no such switch, because their middleware sends `fallback-credit-2026-07-01` every time. In the five configurable SDKs, that same beta is only a default, and the setting that replaces or empties it is the `betas` option.